`data-puller` is one of three leaf workers, or subordinate workers, in the Model Builder managed-agent template of Anthropic's anthropics/financial-services repository. Its tools are `Read` and `Grep`, and it has read-only connectors to CapIQ and Daloopa. It is the only leaf worker in the template with connectors, since `builder` and `auditor` have none.